Retrieving relevant statutes, analyzing documents and synthesizing findings into structured legal analysis are different parts of a legal task, and each can be assigned to a specialized agent working in coordination with the others. This arrangement is called a coordinated multi-agent workflow. The Claude customer case study on GC AI reports that the company's architecture now supports it. GC AI is a platform built for in-house legal teams, with Claude powering the intelligence layer inside its proprietary legal workflows.